A support team lead has a Claude Cowork plugin ready, with her team's best ticket triage skills bundled inside. A friend at another company described handing a plugin to IT and seeing it published, but she has never heard of anything similar where she works.

How you distribute a Claude Cowork plugin depends on what your admin has set up. Some organizations have a private marketplace, an admin-managed catalog of company-approved plugins, already running with a clear owner to hand things to. Others haven't set one up yet. Her friend's company is in the first group, and hers could be in either. If she doesn't know who could get the plugin onto the marketplace, finding that person is her real next step. Likely candidates include a team lead, an enablement or operations owner, or IT.